# Troubleshooting: my open connector review request was canceled

**Applies to:** sign-up from your connector, the Claude feature that shows a **Continue with Claude** dialog box to people who add your connector. It belongs to signing in with Claude, a Beta Service whose behavior can change.

**Symptom:** You requested a review of your connector in the Claude Console. The request is no longer open, and the connector's status reads **Test link only** or **Not approved**.

**Cause to check:** Find out whether anyone changed the OAuth app that your live server uses. When a change to that app starts a review of the app, an open connector review request is canceled. The connectors that it covered go back to **Test link only** or **Not approved**, which matches the symptom.

Status alone doesn't settle the cause. Anthropic can approve an app without approving a connector, so look for an app change that started a review before you conclude that the request was canceled this way.

**Fix:**

1. Wait until the app's review has ended.
2. Sign in with a Claude account that holds both required roles: Admin in the Console organization, and a role that manages the listing in the claude.ai organization that owns it. On a Team or Enterprise plan, use an Owner or Primary owner, because the claude.ai Admin role can't manage listings.
3. Request the connector review again. Your connector appears under **Connectors** on the app's **Settings** tab.

Running the connector's test page on claude.ai doesn't replace the last step, because testing doesn't start a review.